Can a development callback on `127.0.0.1` stay in place when you publish a Linked billing app in the Claude Platform OAuth beta? Yes: `127.0.0.1`, `localhost`, and `[::1]` count as local redirect URIs and are exempt from matching the homepage. Other redirect URIs must use the homepage's hostname, minus a leading `www.`, or a subdomain of it. They escape that requirement only when your organization's previously proven domains cover the homepage along with all the non-local redirect URIs. Check the list on the app's **Settings** tab before publishing.